**How can one container image switch between staging and production federation settings without a code change?**

*We use Workload Identity Federation with the Claude API. I'd like to stop hardcoding rule IDs in our app. Is there a config file mechanism?*

Use profiles. A profile is a named configuration file, and the Anthropic SDK and the `ant` CLI both read it. You can put your Workload Identity Federation (WIF) parameters into a profile and ship that file inside the container image. To move between environments, keep one profile per environment and pick the one you want by name, for example by setting `ANTHROPIC_PROFILE=staging-profile`. Your application code stays the same, because only the loaded profile changes.